One helper agent in Fatima's bookkeeping workflow went quiet, and she can't tell whether it finished, is waiting on her, or gave up.

In Managed Agents on the Claude API, the `session.thread_status_idle` event answers this for a single thread. The beta List Events endpoint, `GET /v1/sessions/{session_id}/events`, returns it. Its `stop_reason` has the same five kinds as the session-wide `session.status_idle` event:

- `end_turn`: the turn completed naturally.
- `requires_action`: the agent is blocked on user-input events listed in `event_ids`.
- `retries_exhausted`: repeated errors used up the retry budget, or an error escalated to `retry_status: 'exhausted'`.
- `budget_reached`: tracked list cost reached the session's budget, or usage includes a model with no list price.
- `refusal`: the model's response was refused.

The event also has `stop_details`, structured refusal information about why the thread stopped. It is `null` when there is nothing more to report.